**Getting small requests back after compacting mid-call**

Full-conversation requests are the temporary price of reaching compaction with an async tool call unfinished on a Claude Messages API message thread (beta header `message-threads-2026-08-12`, edit `compact_20260112`). To decide when threading can resume, test each subsequent compaction with two questions. Does it include a summary? Is it free of running calls? A "no" to either means carrying on without `thread`. With two "yes" answers, open a new thread, leaving the earlier messages out and using a single item as its starting point: that later `compaction` block.